The size of a Claude Desktop 3P rollout decides how users should be added in the Enterprise Admin Console. A broad rollout can let people join the first time they sign in, or sync them from the company directory, by using JIT or SCIM provisioning. A pilot needs membership limited to the people an administrator invites, and the way to get that is to keep the default setting, **Invite only**.